**Can I bring my own encryption key for the data Claude stores?**

*I'm new to the Claude Platform. Is there a way to have stored data encrypted with a key from our own cloud account instead of one Anthropic owns?*

Yes. The feature is called customer-managed encryption keys, or CMEK. You create the key yourself in one of three key services: AWS KMS, Google Cloud KMS, or Azure Key Vault. Anthropic then uses that key to encrypt data at rest, meaning data that Claude keeps in storage. Note the scope: the key covers certain stored data, not all of it. Which data falls under your key depends on the Claude product you use.